The Claude Tag usage page, found in admin settings at https://claude.ai/admin-settings/usage/claude-tag, shows a per-channel breakdown of usage. Because Claude Tag bills Slack channel work by usage and not by seat, this page is how a Team or Enterprise organization learns what its team's usage costs. The way to do it is to run a pilot with a spend limit set, which caps how much of the Owner-funded usage balance Claude Tag can use each billing period, and watch the breakdown as people hand Claude work.